A sales trainer notices that the agent rebuilds the same small formatting program every time she asks for a branded deck. Anthropic described a matching case in its January 22, 2026 article on Agent Skills, as a real example of a script used as a tool inside a skill. Anthropic kept seeing Claude write the same script to apply Anthropic styling to slides, so it asked Claude to save the script as a tool for itself:

```python
# anthropic/brand_styling/apply_template.py
import sys
from pptx import Presentation

if len(sys.argv) != 2:
    print("USAGE: apply_template.py <pptx>")
    sys.exit(1)

prs = Presentation(sys.argv[1])
for slide in prs.slides:
    ...
```

The matching documentation in `slide-decks.md` simply references the script, with the line "Use the `./apply_template.py` script to update a pptx file in-place."